**Q: If I sum everything from Anthropic's cost endpoint, that's our complete Claude API spend, right?**

Not if your organization uses Priority Tier. `/v1/organizations/cost_report`, the Cost API endpoint of the legacy Usage and Cost API for Claude Console organizations, gives service-level cost breakdowns in USD for three cost types: token usage, web search and code execution. Priority Tier costs are left out because Priority Tier uses a different billing model. A total built from this endpoint therefore contains no Priority Tier spending at all. To follow that traffic, use the usage endpoint, `/v1/organizations/usage_report/messages`, where Priority Tier usage appears under the `priority` value of `service_tier`.